A dental-supplies distributor has three subsidiaries, each with a Claude organization linked under the distributor's own. The CFO wants one monthly figure for tokens and one for dollars, and a developer has been adding up three screenshots by hand.

The Usage and Cost Analytics API (beta) can do that addition. A parent organization can report on its child organizations, meaning the ones linked under it, through both `GET /v1/organizations/analytics/usage` and `GET /v1/organizations/analytics/cost`. The credential is a `read:analytics` key created at the parent organization level, and each request carries the `anthropic-beta: analytics-usage-cost-2026-08-24` header.

With no extra parameters, every row already sums usage or cost across the children. The sum has one silent gap: a child organization with HIPAA readiness enabled is left out, and the response gives no sign of it. The developer should check that setting before calling the figure group-wide.